**Q: For embedding Zoom in Electron with the Zoom Claude plugin, I assumed the OAuth skill comes first, since auth usually does. Is that the order?**

No, the listed order is the other way around. In the partner-built Zoom plugin for Claude, the Electron Meeting Embed use case defines a skill chain, meaning the sequence of the plugin's skills to draw on for the task. That chain has two entries:

1. `meeting-sdk/electron`
2. `zoom-oauth`

So the Electron Meeting SDK skill leads and the `zoom-oauth` skill follows it. This use case is the plugin's path for placing Zoom meetings inside a desktop Electron application.